**Q: My guess is that the daily-brief agent from Anthropic's claude-quickstarts repo rewrites its own preferences as it learns what I like. Is that how it works?**

No. The agent in the daily-brief quickstart, a scheduled Claude Managed Agents agent that posts a weekday brief to Slack, cannot edit its preferences file. It only reads the file, and it does so at the start of every run. Changes come from you, by one of two routes: edit the file in the Console, or use the script `scripts/seed-preferences.sh`. Since the file is read again each time the agent starts, the next run follows whatever you changed, such as a new Slack channel to read or a different length limit.